**Our dashboard colors OCSF events green or red from `status_id`. Can I feed it the `status` of Claude security control attestations?**

No. For the Compliance API Security posture activity `org_security_control_attestation_updated`, do not map `status` to `status_id` in the Open Cybersecurity Schema Framework (OCSF), and do not translate it into any pass or fail value. An attestation is a statement that a person makes about a security control. It is not the outcome of a check, so a value such as `completed` records what someone stated rather than a verified result. In the OCSF 1.6.0 mapping, the value is copied unchanged to `entity.data.status`:

```json
{ "entity": { "data": { "status": "completed" } } }
```